**An eval for a Claude app just grades text responses, doesn't it? I was going to start building on that assumption.**

Text is only one possibility. The output of a Claude flow under evaluation can be text, JSON, a tool trajectory (the sequence of tool calls the model makes) or a file. An FAQ assistant may return prose, an invoice extractor may return JSON, an agent's output may be its tool trajectory, and a report generator may write a file.

Check which one applies before you build. Open the flow's entry point, meaning the function, endpoint or script that turns a user input into the output that matters, and read what it produces. The same read-through should also tell you the model, provider, system prompt and tools.